`system` on a coordinator agent carries the delegation rules for a Claude Managed Agents multiagent session (beta), in which that agent hands work to subagents. It should say which work goes to which agent, how many subagents run at once, what the coordinator keeps, what is too small to delegate, and which tasks start a dynamic workflow run (a run that handles work with many pieces). An example argument for `client.beta.agents.create()` in the Python SDK:

```python
system=("Send each document to Extractor, four at a time, then to Verifier. "
        "Fix single typos yourself. Keep the final table for yourself. "
        "For hundreds of documents, start a workflow run.")
```